The onboarding flow of an interior-design brief writer fires a "your data isn't retained" email as soon as a design studio matches Anthropic's eligibility list. A developer reviewing the trigger suspects that it fires too early.

It does. On Claude Platform, a match alone doesn't turn on zero data retention (ZDR). A company shouldn't tell an end customer that ZDR applies until four things are all true:

- ZDR access is on.
- The company has recorded that the customer is eligible.
- The customer is marked as eligible on their user profile.
- The customer's traffic has moved to the workspace with ZDR.

Order matters too. Marking happens once access is on, and the traffic moves after marking. The developer rewires the email so that it goes out after the studio's traffic has moved and the other three conditions are confirmed.